Someone building a test harness for an agent demands screenshots as proof that a test passed, and then realizes a database or infrastructure check has nothing to photograph. The riv2025-long-horizon-coding-agent-demo project, an archived Anthropic repository, faced this when a gate in `src/security.py` required a Playwright screenshot and console file for every passing test. Its CLAUDE.md describes the fix under issue #22, made in commits on `kb/improved-harness`.

A new script, `frontend-scaffold-template/backend-verify.cjs`, runs shell commands and produces two artifacts, a `-result.txt` file and a `-console.txt` file. An alternative verification path was then added to `src/security.py`. Instead of requiring screenshots, it accepts a `-result.txt` file that contains this sentinel, a marker showing which tool produced the result:

```
VERIFIED_BY: backend-verify.cjs
```

With that path in place, backend tests had a way to be marked as passing.